**Briefing: when `/code-review` declines to run, and the ground rules it sets**

*What it is.* `/code-review` is a command of the code-review plugin in Anthropic's repository anthropics/claude-plugins-official. Its definition lives at `plugins/code-review/commands/code-review.md`, where the frontmatter gives the description "Code review a pull request" and sets `disable-model-invocation: false`.

*The first gate.* Before any code is examined, the command launches a haiku agent to decide whether a review should happen at all. The process stops if any of these is true:

- The pull request is closed.
- The pull request is a draft.
- No review is needed, as with an automated pull request or a trivial change that is obviously correct.
- Claude has already left a comment on it.

The last condition is checked by looking for comments left by claude in the output of this command:

```bash
gh pr view <PR> --comments
```

*An explicit exception.* Authorship by Claude is not a reason to skip. The command notes that pull requests generated by Claude are still reviewed.

*Ground rules for agents.* Two assumptions apply to every agent and subagent in the run, including the haiku agent at the gate. First, all tools are treated as functional and error-free, so agents do not test them or make exploratory calls, and this must be made clear to every subagent that is launched. Second, a tool is called only if completing the task requires it, and each call should have a clear purpose. Claude is also directed to create a todo list before it starts.